# Questions and answers on terms and versions in "Ship Your First Managed Agent"

**Which words does Claude Code use when it explains its work?** The CLAUDE.md of the "Ship Your First Managed Agent" workshop (anthropics/cwc-workshops) requires the exact names of the Claude Managed Agents platform. There are ten: agents, environments, sessions, events, skills, custom tools, multiagent, threads, memory stores and session outputs.

**Where do custom tools run?** They run on the participant's own machine, in the function `handle_tool()`.

**Does a sub-agent's custom tool call need special treatment?** In a multiagent session, such a call comes in on the session stream with `session_thread_id` set. The workshop notes say to answer it like any other.

**What can a participant adjust after a part passes?** Each part has a place for optional changes, which Claude Code makes on request. For Part 1, `prompts/commander.md` holds what the commander is told. For Part 2, `prompts/investigator.md` sets how an investigator is briefed and what it hands back. For Part 3, `memory-seed/*.md` contains what the team already knows. For Part 4, `skills/postmortem-report/SKILL.md` defines what the postmortem must contain and how it should look.

**What do those edits become on the platform?** At the next dashboard rerun or `check.py` run, a changed prompt produces a new agent version and a changed skill folder produces a new skill version. A changed `memory-seed/` produces a freshly seeded memory store.

**Why might an edit seem to have no effect?** Sessions that were already running keep what they started with. Seeing the change requires starting a new session.